**A database backup leaves out file contents**

Backing up the database of a self-hosted Claude Managed Agents server doesn't capture what is inside the files handled by the Files API (preview). Encryption is similarly absent: the server applies none to those contents. They live apart from the database, in the bucket or directory called the file store, so arrange that store's backups and encryption yourself.